**`sampling.tools` in MCP 2026-07-28 `ClientCapabilities`**

`tools` is an optional sub-field of `sampling`, the Model Context Protocol (MCP) client capability for sampling from an LLM. In schema version 2026-07-28, it states whether the client supports tool use via the `tools` and `toolChoice` parameters. A client declares it in `ClientCapabilities` as follows:

```json
{ "sampling": { "tools": {} } }
```

The parent `sampling` capability is deprecated as of protocol version 2026-07-28 (SEP-2577) and remains in the specification for at least twelve months.